# From clinical notes to policy criteria

Medical necessity review matches two bodies of information: what the patient's record shows and what the coverage policy requires. In the Prior Authorization Review skill from the anthropics/healthcare repository, the Intake & Assessment subskill prepares each side separately and then compares them.

The record comes first. Step 3 has Claude parse the provider's documentation into seven categories. The chief complaint is the primary reason for the service. Diagnoses are captured with their severity. Clinical findings cover labs, imaging and exam findings, with dates. Prior treatments list the therapies tried, when, and with what outcome. Severity indicators include symptoms, functional limitations and progression. Medical history includes comorbidities, and the provider assessment holds the clinician's reasoning and justification. Overall confidence for this step is the average of the extraction confidence scores, and when it falls below 60% the skill instructs Claude to warn the user.

The policy side is prepared in Step 4, which runs only if a policy was found during the earlier validation. LCDs and NCDs are Medicare coverage policies, and their details are retrieved this way:

```python
lcd_details = cms_lcd_details(
    lcd_id="[LCD_ID]",
    include_codes=True
)
```

Four things are drawn from the result: coverage criteria, covered indications (diagnoses), documentation requirements and exclusions.

Step 5 brings the two together. Taking the coverage criteria one at a time, Claude is to search the extracted clinical data for supporting evidence, label the criterion MET, NOT_MET or INSUFFICIENT, and document the specific evidence along with a confidence value.